To select a Claude model from Go in a way that holds on every release of the Anthropic Go SDK and for every model, write its id as an ordinary string literal. Claude Opus 5.6, for example, is chosen by this field inside `anthropic.MessageNewParams`:

```go
Model: "claude-opus-5-6",
```

A bare string fits there because the SDK's model type, `anthropic.Model`, is an alias for `string`.